# The Sentry connector in Claude Tag

Claude Tag can be connected to Sentry so that Claude brings errors and stack traces into incident threads. This works in any channel where the Sentry connector is turned on. A connector, in this setting, is a saved link between Claude Tag and an outside service, configured with a credential and a list of allowed websites.

**Whose access it uses.** Claude reaches Sentry through a credential of its own. It does not borrow the login of the person who mentions `@Claude` in the thread, nor that of any other member.

**What kind of integration it is.** The connector makes calls to Sentry's HTTP API. Two similar-sounding things are easy to confuse with it, and it is neither: it is not an MCP server, and it is not the personal claude.ai connector that an individual member might have set up.

**What it needs alongside it.** The connector supplies access, while the knowledge of how to call Sentry's API comes from the Sentry plugin in Anthropic's plugin marketplace. Pair the two when setting up Sentry for Claude Tag.

**Where the credential is applied.** Claude Tag has a component called the Agent Proxy, which injects the Sentry credential at the network boundary. That injection point lies outside the sandbox.

| Piece | Role |
| :- | :- |
| Sentry connector | Calls Sentry's HTTP API with Claude's own credential |
| Sentry plugin | Tells Claude how to call that API |
| Agent Proxy | Injects the credential at the network boundary, outside the sandbox |